Teams that collect OpenTelemetry (OTel) metrics, events or spans from Claude Code received four extra attributes with version 2.1.317 on November 3, 2026. Each name begins with the `anthropic.` prefix, and the endings are plan, seat type, provider and custom base URL. The exact names are:

```
anthropic.plan
anthropic.seat_type
anthropic.provider
anthropic.custom_base_url
```